An engineer maintains a code migration bot on Claude Models on Google Cloud (Anthropic managed). Today the bot pauses, sends its whole transcript to a second model in a separate call, and pastes the returned plan back in. The engineer wants to drop that glue code, and the company's configurations use several Opus versions, some of them older.

The advisor tool replaces the workaround. The executor model, which performs the task, calls an advisor model that Anthropic runs server-side; the advisor reads the conversation and returns strategic guidance. On Claude Models on Google Cloud (Anthropic managed), the tool is in beta on the Messages API, and six Opus models are supported: Claude Opus 5.6, Claude Opus 5.5, Claude Opus 5, Claude Opus 4.8, Claude Opus 4.7 and Claude Opus 4.6. The engineer can check each configured version against that list, then add a tool of type `advisor_20260301` to the request's `tools`.